An administrator blocks long-term bearer tokens for Claude on Amazon Bedrock, and a week later a developer generates a fresh long-term token (an Amazon Bedrock API key) in the console and finds that it works. The cause can be where the Deny policy sits. Each long-term token generated in the Amazon Bedrock console gets a newly created IAM user, so the new token belongs to a different user. The policy misses it when it was attached to one IAM user, which blocks that user's tokens and no others.